**How to reduce token usage on Claude Sonnet 5 in three passes**

Output tokens from Claude Sonnet 5 go to thinking and to response text. A developer on the Claude API can work on both.

**Pass 1: test `medium` effort.** The effort parameter balances intelligence against token spend, and `medium` is the level for cost-sensitive use cases willing to trade some intelligence for fewer tokens. A team arriving from Claude Sonnet 4.6 may be running above its old baseline: roughly speaking, Claude Sonnet 5 at `medium` compares to Claude Sonnet 4.6 at `high`, and Claude Sonnet 5 at `high` compares to Claude Sonnet 4.6 at `max`. When benchmarking the two, match observed thinking length and ignore the effort names. If hard workloads under-think at `medium`, raise effort, and prompt for more thinking only where finer control is needed.

**Pass 2: trim unneeded thinking.** Adaptive thinking is on by default, and large or complex system prompts can make Claude Sonnet 5 emit thinking blocks more often than desired. Tell the model that thinking adds latency, that it belongs only where it meaningfully improves answer quality (typically multistep reasoning), and that it should respond directly when in doubt. Measure the effect on performance.

**Pass 3: shorten the replies.** Claude Sonnet 5 sizes its answers to the task, usually briefly for simple lookups and at greater length for open-ended analysis. To push verbosity down, add:

```text
Provide concise, focused responses. Skip non-essential context, and keep examples minimal.
```